`migrate` is a subcommand of the `claude-api` skill, Anthropic's open-source Agent Skill for building with the Claude API. It provides step-by-step guidance for moving an application to a newer Claude model. The guidance covers breaking changes as well as shifts in behavior. It belongs to the skill's Messages API material and is run by typing:

```text
/claude-api migrate
```